**Entering secret values for the self-hosted Agent Proxy**

Secret values for Claude Code's self-hosted Agent Proxy are entered by you personally, not on a command line and not in chat. Anything longer than a short token, such as a private key's base64 text, should come from a file or from a pipe on standard input. The reason is that a terminal cuts a typed or pasted line at 4,095 characters on Linux and at 1,024 characters on macOS.